# Claude Tag settings that need an Owner

Certain settings in Claude Tag, Claude's Slack integration, can be changed only by an Owner of the Claude organization. For those settings, holding a role with the **Claude Tag Admin** permission isn't enough: the change is refused with a permission error, the previous value remains, and the request has to go to an Owner. One example of such a setting is **Channels Claude can search**.